A cost accountant at a food processor wants yesterday's scrap shown in dollars at the morning meeting. Her company runs Infor M3 as its ERP, the business system that holds its orders, and she asks where a cost for each part will come from.

The `daily-production-report` skill in the Claude for Manufacturing plugin lists the ERP connector as its source for standard cost per part. Infor M3 is the exception: according to the skill file, it gives no standard cost per part. In that case the cost read order in the plant profile, the plant's saved setup, applies.

The skill points to `../../shared/erp-connectors.md` for this limit. It prices scrap and downtime in dollars with the rate assumption stated in the report.